**The option to stop prompts is missing in Cowork**

A finance analyst uses Cowork to draft month-end reminders and send them through Outlook. She approves each send by hand and can't find a way to tell Claude to stop asking, although her admin says the sending tool is already permitted.

A separate organization setting governs this. In Cowork, users can choose Always allow for Microsoft 365 connector tools only when **Allow "Always allow" for connector tools** is on. Always allow is the choice that lets Claude use a tool without asking anyone first. While the organization setting is off, she can't make that choice in Cowork.

She should ask her admin to turn the setting on. Changes an admin saves apply right away.